Deciding when to trim a long chat is the job of a small helper in a reseller's gateway. It measures the conversation's size before each turn for a math-competition club that buys Claude API access. The helper was written separately, so it omits the club's label that the chat requests carry.

That label is the ID of a `passthrough` user profile, the kind created for a company that buys API access from you. When a conversation's requests switch between that ID and a different ID or none, token counting can leave out the earlier thinking blocks. The helper's number may then omit part of the conversation.

Token counting requests accept the ID the same way Messages requests do. The developer sends the club's `uprof_` ID in the `anthropic-user-profile-id` header on every count, ideally from the shared client wrapper that sets it for the chat.